An operations manager at a property company notices that her maintenance-triage agent skipped a step again. Her fix each time has been to add another sentence to its instructions, and each fix seems to fade during long runs.

Jack Hayford, engineering lead for Outtake's agent platform, described this pattern from building the Recon Agent, a long-running cyber investigator built on Claude. In Anthropic's July 22, 2026 article he said: "When you're building these long-running agents that get complicated over time, prompts are suggestions." The natural response to a miss, he said, is to add to the most plastic part of the agent. Slipping "when X happens, make sure you do Y" into the system prompt may work initially, but as the agent runs longer, "every single word in that prompt will probably be ignored eventually." Outtake's remedy was to move must-do behavior into the agent's guardrails.